Noor writes an interactive fiction game in which players chat with Claude for hours, and she asks for the story so far to be condensed on a timer. Sometimes the timer fires at the very start of a session, and sometimes in the middle of an unfinished reply. Each case fails differently.

The Claude Messages API returns HTTP 400 for both kinds of compaction request. If the request ends on an `assistant` turn that is not finished, the code is `compaction_incomplete_turn`. If `messages` holds no `user` or `assistant` content to summarize or adopt, the code is `compaction_nothing_to_summarize`.

Noor adds two checks before her timer sends anything: that `messages` contains some `user` or `assistant` content, and that the request does not end on an unfinished `assistant` turn.